An infrastructure engineer named Olu supports two teams that use the Claude API. One team's environments are cloud ones and the other team's are self-hosted. He has sketched two lookup routines, one for each kind, and assumes each needs its own endpoint and its own response type.

One routine is enough for the lookup. The beta Get Environment endpoint, `GET /v1/environments/{environment_id}`, returns a `BetaEnvironment` object, which is a unified Environment resource for both cloud and self-hosted environments. Olu passes either team's ID to the same path, with the header `anthropic-beta: managed-agents-2026-04-01` that the endpoint's examples use, and receives the same kind of resource. In the example response for a cloud environment, the top-level `type` is `"environment"`, while the `type` inside `config` is `"cloud"`.